**A quick check from the terminal**

Hana is a data journalist who submitted a bulk job of council minutes to Claude for tagging. She doesn't want to write a program just to see how it's going; a single command in her terminal would do.

The Claude API's Retrieve a Message Batch endpoint works directly with curl. Hana sets two shell variables, `MESSAGE_BATCH_ID` for the batch's ID and `ANTHROPIC_API_KEY` for her key, then runs:

```bash
curl https://api.anthropic.com/v1/messages/batches/$MESSAGE_BATCH_ID \
    -H 'anthropic-version: 2026-10-21' \
    -H "Authorization: Bearer $ANTHROPIC_API_KEY"
```

The key travels as a Bearer token in the `Authorization` header, and `anthropic-version` is set to `2026-10-21`. The reply is a `MessageBatch` object in JSON. The endpoint is idempotent, so she can rerun the command whenever she wants to check for completion.